A developer working in Claude may want Convex's whole setup guide, or may need only a single part of it. Both requests are served from the Convex runbook, which Claude can retrieve in full or by section. In the Convex connector listed in the Claude marketplace on claude.com, the tool that does this retrieval is `get_runbook`.